The `name` field of a user-defined tool in the Claude API should be clear and descriptive. Good examples are `get_weather`, `search_database` and `send_email`, each of which states the action that the tool performs. Within `input_schema`, the JSON Schema for the tool's inputs, every property should also carry its own `description`. The `location` property of a weather tool illustrates this:

```json
"location": {
  "type": "string",
  "description": "City and state, e.g., San Francisco, CA"
}
```